`offer-letter-template.md` is a reference file in the job-post-builder skill of Anthropic's Small Business plugin, kept in the GitHub repository anthropics/knowledge-work-plugins. It serves as the base template for the offer letter .docx file. The letter is built around bracketed fields such as `[DATE]` and `[CANDIDATE FULL NAME]`. Each one is either replaced with an actual value or left as a placeholder for the user to fill in, and any placeholder that remains is marked clearly so it is obvious what still needs completing before sending.